**Building data apps and analytics tools on Databricks**

Requests for a data app, an analytics tool, or a custom interactive visualization on Databricks point to the Databricks Apps platform. A bare request to "create a dashboard" is different, because it refers to managed AI/BI (Lakeview). For the app-building cases, the Databricks plugin in the Claude plugin marketplace includes a skill called `databricks-apps`.